**If our command filter for Claude's bash tool is strict enough, can we skip the container and run the shell straight on the host?**

No. Command validation for the bash tool is a tripwire that catches obvious mistakes, and it should not be treated as an enforcement boundary. The real control is isolation: the entire bash session runs inside a container or a virtual machine.

Validation is still worth adding, and its form matters. Use an allowlist, which names the commands that may run, rather than a blocklist, which names the forbidden ones. A blocklist misses every command its author didn't anticipate. An allowlist check has gaps too: a Python validator that tokenizes with `shlex.split` sees `data.txt|grep` in `cat data.txt|grep x` as a single token and misses the pipe.